Why would a large language model overlook a fact in the middle of a long prompt while catching one at the start or the finish? The behavior is not an odd glitch; it is structural. Its cause lies in transformer attention patterns, which naturally give more weight to the edges of the context window, meaning the beginning and end of the text supplied to the model. This is the reason position deserves attention when assembling long context for Claude.